**`.claude-plugin/` in a Claude Code plugin**

The `.claude-plugin/` folder sits inside a Claude Code plugin's directory and holds the manifest, saved as `.claude-plugin/plugin.json`. It can be created together with the plugin directory:

```bash
mkdir -p my-first-plugin/.claude-plugin
```

Nothing except `plugin.json` belongs in this folder. Components such as skills go directly under the plugin root (here `my-first-plugin/`), beside `.claude-plugin/` and never inside it.